The key is back on, new orders are flowing, and the developer of a bakery's custom-cake quoting tool is about to close the ticket. A colleague had disabled the company's encryption key for three days by accident. Then a customer asks why Tuesday's quote never arrived.

Re-enabling a customer-managed key (CMEK), or restoring Anthropic's access to it, is the correct fix on Claude Platform, but it has two limits. CMEK is the arrangement, offered through Enterprise Frontier Safeguards (beta) or Enterprise Data Controls, in which Anthropic encrypts workspace data with a key the customer holds.

First, requests that failed while the key was revoked or disabled aren't retried. Tuesday's quote won't appear on its own, so the tool has to send that request again. Second, retention periods kept running for those three days; the time with the key off did not pause them.